Whenever a Claude API request carries at least one tool, a tool use system prompt applies, and it is specific to the model. That holds no matter which tool is present. A request that lets Claude ask for shell commands therefore has two overheads to sum: this per-model system prompt, plus the separate input tokens contributed by the definition of the bash tool. Counting only the bash tool definition understates the request's input.